# Questions and answers: background activity of the Claude Science desktop app

These answers describe the standalone Claude Science desktop app. It has closed, with access ending on December 16, 2026 (January 8, 2027 for Enterprise), and Claude Science is now in Claude.

**What happens when the app hits an error?**
It sends an error report to the error-reporting service Anthropic uses. The report names the type of error and where in Claude Science's own code it occurred.

**Which details travel with the report?**
The app's most recent telemetry events are included, together with three version numbers: the app's, its runtime's, and the operating system's.

**Does the text of the error message go along?**
No. Each report is redacted on the member's computer before it is sent. Error messages are removed, and any code location outside Claude Science's own code is blanked.

**Could a file path or a username appear?**
Reports contain no file paths, file contents, research data, or conversation content. They also contain no usernames, account identifiers, or organization identifiers.

**Can an admin stop the reports?**
Yes, on the device. Setting `disable_telemetry = true` at the top of config.toml, above the first line in square brackets, stops error reports and product-usage telemetry.

**Can an admin stop the background check for updates?**
A separate key in config.toml does that:

```toml
[update]
auto_update = false
```

On a Mac where Claude Science opens in its own window instead of a browser tab, this key requires version 0.1.69 or later. Members keep the ability to check for and install an update from inside Claude Science, so a Mac copy can still switch to its own window.